The frontier-tier cell, a run of the frontier Claude model tier, was part of the real ordinary-workload migration program. Replaying that migration under the model × effort walk, an eval-driven search for the cheapest passing tier and effort pairing, shows the winner is reached in two low-effort cells without it. The cell still has a role: it serves as the walk's declared quality probe. Such a probe is needed because the walk never fires the expensive corner of the grid by construction, leaving the quality ceiling otherwise unmeasured.